Beta headers are Claude Platform's opt-in switch: they allow access to experimental features and new model capabilities before those become part of the standard API. `compact-2026-09-04` is one example, required for compaction and preserved thinking, a beta on select models in which thinking can stay valid after the API summarizes older messages. A request may carry several, and the Python SDK accepts them as a list passed to the `betas` argument of `client.beta.messages.create`:

```python
BETAS = ["compact-2026-09-04", "thinking-binding-controls-2026-08-01"]
```